**If the fixed client stores nothing on `self`, how does it still report stats? And won't an empty batch divide by zero?**

In the corrected async Python client from the Claude Cookbook "Memory & context management with Claude Sonnet 4.6" (published May 22, 2025), `get_summary(results)` is a `@staticmethod`. It receives the results list as a parameter and does not depend on instance state:

```python
results = await client.fetch_all(endpoints)
print(f"Summary: {AsyncAPIClient.get_summary(results)}")
```

The returned dictionary has four keys: `total_responses`, `successful`, `errors` and `success_rate`. Successes are counted from each result's `is_success` property, and errors are the remainder. An empty list is handled, because the rate is computed as `successes / len(results) if results else 0`, which gives a `success_rate` of 0.